Paying for Claude API calls, playground sessions or Claude Code usually means buying credits first and spending them afterward. That is the prepaid usage credit model, and it is how most organizations are charged when they use these three products through a Claude Console account. The exception is an organization with an invoicing arrangement. It receives a monthly bill for its usage, a method called monthly invoicing.